**"Can't sign in to" on Claude's approval page**

"Can't sign in to", followed by the app's name, is what Claude's approval page shows people outside your Claude Console organization when the OAuth app's **Who can link** setting is limited to that organization. Opening the app to other people fixes it. With Anthropic's approval in place, anyone can sign in after a few minutes. Without it, only test users can until approval comes. Warning: opening an unapproved app removes sign-in for members who aren't test users. Adding up to 10 of them as test users in the same save keeps their access. Signing in with Claude is in beta.